`model` is a required field of the CreateAgent request in Claude Managed Agents, which is in beta. It accepts two forms. The first is a bare string holding the model ID, such as `"claude-opus-5-6"`. The second is an object shaped `{id, speed?, effort?, inference_geo?}`, in which `id` carries the model ID and the three members marked with a question mark are optional.

```json
{ "name": "Assistant", "model": "claude-opus-5-6" }
```